**Finding out which tool Claude wants, and with what arguments**

To execute a client tool call from the Claude API, an application needs three things: which tool to run, what to pass it, and a unique label for pairing the result with the call. These arrive as `name`, `input` (shaped by the tool's `input_schema`) and `id`, all inside a `tool_use` content block. One response can hold several such blocks, possibly after some text, and it signals them by setting `stop_reason` to `tool_use`.

```json
{
  "type": "tool_use",
  "id": "toolu_01A09q90qw90lq917835lq9",
  "name": "get_weather",
  "input": { "location": "San Francisco, CA", "unit": "celsius" }
}
```